**Pull request: enable server-side refusal fallbacks for the research assistant**

**Why.** Our Python calls to Claude Fable 5.2 send no `fallbacks` parameter. Because refusal fallbacks on the Claude API are opt-in, a refused request currently just stops and the user gets no answer. Including the parameter is the recommended default for `claude-fable-5-2` code.

**What changes.** The call moves to the beta namespace of the Anthropic Python SDK and names Claude Opus 4.8 as the fallback. A served-by check is added after it.

```python
response = client.beta.messages.create(
    model="claude-fable-5-2",
    max_tokens=16000,
    betas=["server-side-fallback-2026-07-01"],
    fallbacks=[{"model": "claude-opus-4-8"}],
    messages=[{"role": "user", "content": "..."}],
)

fallback_ran = any(
    entry.type == "fallback_message" for entry in response.usage.iterations or []
)
if fallback_ran and response.stop_reason != "refusal":
    print(f"Served by {response.model}")
```

**Notes for reviewers.**

- I read `usage.iterations` instead of counting `fallback` content blocks. Those blocks mark where one model declined and another continued, and sticky turns, which the fallback model serves, have none, so a count would under-report.
- Please keep the `stop_reason` comparison. Opus 4.8 can refuse too, and such a response must not be logged as served.

**Billing impact.** A rescued request is priced at Opus 4.8's own rates, with cache repricing applied for us. A decline that Fable 5.2 makes mid-stream is still billed at normal rates.

**Out of scope.** Our nightly Batches API job is untouched, since that API rejects the parameter. A deployment on Amazon Bedrock, Vertex AI or Microsoft Foundry, where the parameter is unavailable, or on Claude Platform on AWS, where it is not listed, would register the client-side `BetaRefusalFallbackMiddleware` instead.